Piecing together the documents for a volunteer program one at a time can stretch over weeks. An organization can instead develop the complete system in a matter of hours by working with Claude. Claude Academy's use case "Create a volunteer management system" attributes this to Claude's ability to take in complex information and synthesize it into frameworks, which is the reason it recommends Claude for the task.